**Fixing hard-to-follow prose by deleting instructions**

Sometimes the way to improve readability on Claude Opus 5.6 is to take text out of the prompt. Consider a support tool whose users say that the answers are difficult to follow. Before anything is added, the system prompt should be checked for old instructions about style, for instance a line telling the model to skip grammar for the sake of brevity. Such lines are outdated style rules. Anthropic tested Claude Opus 5.6 without them and found its writing more natural and easier to read.